`case_reviewed_by_end_customer` is an error code of the beta Respond to Review Case endpoint on the Claude API, `POST /v1/compliance/review/cases/{case_id}/respond`. It arrives in `error.details.error_code` with a 403 status. The code means that the caller's end customer reviews this compliance review case instead of the caller. A compliance review case is a record of an organization's messages that Anthropic flagged and sent to the organization to review.